The use-case-triage skill in Anthropic's ai-governance-legal plugin (claude-for-legal repository) calls itself "a gateway, not a destination." Its job has three parts: classify a proposed AI use case, flag what is required, and route the matter onward. It does not carry out the in-depth analysis itself. In the skill's words, "The aia-generation skill does the deep work," where AIA refers to an AI impact assessment.